`updated_at` is the last update timestamp of a project in the Claude Compliance API's project details, given as a date-time string. Its behavior has a condition tied to `is_coordinated`, the flag that is true when a project's conversations are remote sessions. For such a project, `updated_at` moves only when the project's own record changes, and a message in one of its sessions does not move it.